**Collectors on private or unresolvable hosts**

If a collector's hostname resolves to a private-network, loopback, link-local or cloud-metadata address, the Claude API refuses to connect when delivering spans to that telemetry destination, the organization's registered OpenTelemetry endpoint. Any reserved or non-publicly-routable address is treated this way, and a hostname that DNS reports as nonexistent or without an address falls in the same category. The delivery gets a bounded number of retries, like a timed-out one. A DNS lookup that times out or meets a server failure is different: that is a temporary DNS failure. The former cases are called an invalid address.